# Code Review: A Managed Settings File for Claude Desktop

An administrator proposed this managed settings file for Claude Code sessions in Claude Desktop:

```json
{
  "permissions": {
    "disableBypassPermissionsMode": "disable",
    "disableAutoMode": "disable"
  },
  "disableMobileSimulatorTools": "true",
  "disableBrowserExternalNavigation": "true"
}
```

**The `permissions` block is correct.** The value `"disable"` on `disableBypassPermissionsMode` keeps users from enabling Bypass permissions mode. `disableAutoMode` is valid at the top level or under `permissions`, and `"disable"` makes Auto mode unavailable in the mode selector. If the aim is to tune Auto mode, drop that line and use `autoMode`, which customizes what the auto mode classifier trusts and blocks organization-wide.

**The last two keys do nothing as written.** Each demands the JSON boolean, and the quoted string is ignored:

```json
{
  "disableMobileSimulatorTools": true,
  "disableBrowserExternalNavigation": true
}
```

**Confirm that the corrected behavior is intended.** `disableMobileSimulatorTools` blocks Claude's tools for controlling and capturing devices in the iOS Simulator pane, but users can still tap around in the pane themselves. `disableBrowserExternalNavigation` reaches further than Claude: users also lose external sites in the Browser pane, and the built-in browser is turned off in Cowork and chat. Localhost previews in the Code tab keep loading. HTML files opened in SSH and WSL sessions no longer run scripts, with Claude Desktop v7.37095.0 or later needed for the file pane.

**One omission.** The author mentioned wanting a common starting model. Add the `model` key with a model ID, which sets the starting model for new local sessions.